For the `tax-prep` skill in Anthropic's small-business plugin, an output preference set to "Best for skill" resolves to the visual artifact, which is the accountant packet's cover rendered as an HTML page in the house style. The skill's stated reason is that "this output is a review page for the owner before it goes to the accountant."